Aisha never opens a terminal. She does all her coding work through the desktop app, and her company's administrator asks her to show where that work leaves data on her Windows machine.

The Code tab of Claude Desktop stores data in three places:

* **Transcripts** go in `~/.claude/projects/`, the same location as transcripts from Claude Code in the terminal. On Windows, `~` means `%USERPROFILE%`, so the `.claude` folder is under Aisha's user profile.
* **The Claude Desktop data folder** holds other data. On macOS it is `~/Library/Application Support/Claude`; on Windows there are several folders to check, including `%APPDATA%\Claude`.
* **Worktrees** are usually in `<project-root>/.claude/worktrees/`, or in the folder chosen in the **Worktree location** setting.

Aisha should look at that setting as well as her project folders, and the administrator should check all three places when securing or deleting local session data.